**Decision guide: which part of ThoughtSpot Spottercode fits the task**

The Claude marketplace lists a plugin called ThoughtSpot Spottercode for people who work with ThoughtSpot developer documentation. With it, a user can search three things: the Visual Embed SDK, REST API v2 and developer guides. The plugin includes three guidance items, and their descriptions line up with those three areas. The questions below match a task to an item.

*Is the goal to put ThoughtSpot content inside a web application?* The relevant item is get-visual-embed-sdk-reference. It gives guidance for embedding ThoughtSpot content in web applications, and the tool it covers for that work is the Visual Embed SDK.

*Does the work involve the ThoughtSpot REST API?* In that case get-rest-api-reference applies. It offers guidance for working with the ThoughtSpot REST API v2. The version number is absent from the item's name but is stated in its description.

*Is the question about ThoughtSpot development more broadly?* For that there is get-developer-docs-reference, which provides guidance for searching general ThoughtSpot developer documentation.

One project can touch more than one area. A developer who embeds ThoughtSpot content in a web application and also works with REST API v2 has a task that matches both get-visual-embed-sdk-reference and get-rest-api-reference. If the same developer then needs to look through the general developer documentation, the matching item in ThoughtSpot Spottercode is get-developer-docs-reference.